**Two Go import paths for `googlecloud`: which one?**

*I've seen the Go `googlecloud` import written with and without `/v2`. Is one a typo?*

Neither is. For Claude Models on Google Cloud (Anthropic managed), the Go SDK offers the beta `googlecloud` package on both module paths. After `go get github.com/anthropics/anthropic-sdk-go/v2`, write:

```go
import "github.com/anthropics/anthropic-sdk-go/v2/googlecloud"
```

A project still on the bare module path runs `go get github.com/anthropics/anthropic-sdk-go`, needs v1.83.0 or later, and writes:

```go
import "github.com/anthropics/anthropic-sdk-go/googlecloud"
```

Look at how the rest of your project imports the SDK and match it. Every import must use the same path: with `/v2` in some imports and the bare path in others, the project doesn't compile.